# Troubleshooting: checking dependencies for OpenTelemetry with the Anthropic SDK

**Situation:** You are setting up OpenTelemetry spans for Anthropic SDK calls in Java, Ruby, Go or Rust and suspect that the dependencies are wrong. Compare your project with the entry for your language.

**Java: is the declared version high enough?** A build file that already declares the Anthropic SDK needs 3.27.0 or later. In Gradle, the line reads:

```kotlin
implementation("com.anthropic:anthropic-java:3.27.0")
```

Maven users check groupId `com.anthropic` with artifactId `anthropic-java`. Where the OpenTelemetry SDK is new to the application, confirm that `io.opentelemetry:opentelemetry-sdk` and `io.opentelemetry:opentelemetry-exporter-logging` are both present at the latest Maven Central version.

**Ruby: did you update the gem?** When `anthropic` is listed in the `Gemfile`, the command is `bundle update anthropic`. Use `bundle add anthropic` only when it is not listed. An application without the OpenTelemetry SDK also needs `bundle add opentelemetry-sdk`.

**Go: does the module path include `/v2`?** Run the first command below. Run the second if the OpenTelemetry SDK is missing from the application.

```bash
go get github.com/anthropics/anthropic-sdk-go/v2@latest
go get go.opentelemetry.io/otel/sdk go.opentelemetry.io/otel/exporters/stdout/stdouttrace
```

**Rust: is the Cargo feature on, and do the versions agree?** The `anthropic` crate is added with the `opentelemetry-0_33` feature. The number in that name dictates the version of the OpenTelemetry crates, so any version other than 0.33 is a mismatch.

```bash
cargo add anthropic --features opentelemetry-0_33
cargo add opentelemetry@0.33 opentelemetry_sdk@0.33 opentelemetry-stdout@0.33
```

The second Rust line applies to applications that aren't using the OpenTelemetry SDK yet.